**Flourish and Orion connectors**

Flourish's connector in Claude for Financial Advisors links Claude to advisors' books of business, so they can work with client information, check rates, manage invitations and prepare for client meetings within Claude. Orion's connector in the same Anthropic suite brings portfolio reporting and Redtail CRM insights into Claude for household reviews, opportunity analysis, meeting prep and follow-up.